**How prop state is handled in multi-segment video prompts**

Whether a prop appears in a video segment is meant to follow from the segment's action line, the single line that prescribes what happens. If that line says "she bites the crystal", the crystal is present; if it says "mouth empty", the crystal is gone, although a reference image showing a conflicting state wins over the wording. Because the action line already constrains props through what it includes or leaves out, a separate state-lock block should not be added. That is the guidance of the narrative-arc reference in the QuickDesign skill, hosted in anthropics/claude-plugins-community.